"Stop once a draft pull request is open and CI passes" is the kind of end condition that lets Claude know a bug fix is complete. It belongs in the same request that asks for the bug to be reproduced and fixed and that states which repository to use. The request is posted as a reply in the thread of the bug report, where Claude Tag, added to the channel and with the repository connected, picks it up.